**Q: I send OpenTelemetry spans to my collector through an `anthropic_telemetry_destination` resource. Can I switch deliveries on and off by setting `state` in my Terraform config?**

No. In the Anthropic Terraform provider, which is in public beta, `state` on `anthropic_telemetry_destination` is read-only. It reports whether the destination receives deliveries through two nested attributes, `enabled` and `disabled`, and Terraform does not change it. A workspace's spans go to every enabled destination that covers that workspace.

If the API disables a destination, use the Console or the API to enable it again. Running `terraform apply -replace` also gives you an enabled destination, but it deletes the old one first, so export stops if the API refuses the new one.